A used-car valuation service submits listings to Claude in bulk, lets it look up comparable prices online, and has it run regression scripts. Now that the company supplies its own encryption key, the developer asks whether what these steps leave stored is under that key.

It is. On Claude Platform, customer-managed encryption keys (CMEK) encrypt Batch API and Skills API data stored at rest, as well as MCP and tool configuration. They also encrypt data stored at rest by web search, web fetch, code execution, bash, text editor, computer use, browser use, structured outputs, MCP connector (beta), advisor tool (beta), and context management (beta).

Two limits apply. Data that isn't at rest, or whose TTL is under 24 hours, stays under Anthropic's key. Structured outputs are turned off for Claude Fable and Claude Mythos models in CMEK organizations.